Revoking access to a shared Claude conversation can be done from a central list rather than from inside the chat. Under Settings > Privacy, in Your data, the "Manage" button beside Shared chats opens a modal of previously shared chats. Each entry carries an "Unshare" control, and clicking it cuts off access to the most recent snapshot the user shared of that chat.